A researcher who is watching their BioRender AI usage should know which requests to Claude draw on it. Asking Claude to draft a new figure does count toward that usage. Asking Claude to search, for example for templates on CRISPR mechanisms, is free whichever BioRender plan the researcher is on. Both kinds of request go through the BioRender connector, which links Claude to the researcher's BioRender account.